A target that already runs on the acquirer's technology offers what the S&P Global tear-sheet skill calls "a strong integration signal," and when that is the case the skill has Claude explain why. The same short analysis looks at the target's technology vendors, describes its tech stack, and judges whether buying it would close a hole in the acquirer's portfolio. In the Corporate Development tear sheet from anthropics/financial-services, this is the Technology / Product Complement bucket of Strategic Fit Analysis.